**Pull request description: update the agent prompt and print its history (Claude Managed Agents, Go SDK)**

*Summary.* This change adds a setup step that revises the system prompt of our coding agent and then prints every version of it. An agent is the stored, versioned configuration from which Managed Agents sessions are started. Both calls are in the Go SDK's beta namespace, `client.Beta.Agents`.

*The change.*

```go
updatedAgent, err := client.Beta.Agents.Update(ctx, agent.ID, anthropic.BetaAgentUpdateParams{
    Version: anthropic.Int(agent.Version),
    System:  anthropic.String("You are a helpful coding agent. Always write tests."),
})
if err != nil {
    panic(err)
}
fmt.Printf("New version: %d\n", updatedAgent.Version)

iter := client.Beta.Agents.Versions.ListAutoPaging(ctx, agent.ID, anthropic.BetaAgentVersionListParams{})
for iter.Next() {
    version := iter.Current()
    fmt.Printf("Version %d: %s\n", version.Version, version.UpdatedAt.Format(time.RFC3339))
}
if err := iter.Err(); err != nil {
    panic(err)
}
```

*Does this overwrite the current prompt?* No. Agent versions cannot be modified. Because the update changes `System`, it produces a new version, and the version we have today stays exactly as it is. The number of the new version is taken from `updatedAgent.Version`, the value the call returns.

*Why print the history?* Each line gives a version number and its `UpdatedAt` time in RFC 3339 format, which lets whoever runs the step see the new entry next to the older ones. The file imports `time` for the format constant.

*Note for reviewers.* The two calls report failure differently. `Update` returns an error directly. `ListAutoPaging` returns nothing but the iterator, which is why the closing `iter.Err()` check must stay: it is the place where a failed listing is detected after the loop stops.